An empty string and a `signature` may be all that one content block holds when Claude calls a tool through the Messages API. The block looks like filler, yet tool use requires that it be returned. When composing the follow-up request, put it in the `assistant` message along with the `tool_use` block. This is the `thinking` block, shown first below.

```json
{
  "role": "assistant",
  "content": [
    { "type": "thinking", "thinking": "", "signature": "EosnCkYICxIMMb3L" },
    {
      "type": "tool_use",
      "id": "toolu_01T1x1fJ34qAmk2tNTrN7Up6",
      "name": "get_weather",
      "input": { "city": "San Francisco" }
    }
  ]
}
```